# Worked example: sorting a story-writing chat into session memory

An author has been developing a short story in an app built on the Claude API, and the history must be compacted, meaning replaced by a summary. The Claude Cookbook's "Session memory compaction" recipe (Anthropic Python SDK, `claude-sonnet-4-6`) defines the summary's headings in `SESSION_MEMORY_PROMPT`. Here is how invented details from such a chat would be filed under five of them.

**User Intent.** The author opened with "a mystery set in a lighthouse" and later asked for it to become a ghost story. This heading takes the original request plus refinements, quotes key requirements directly and shows how the goal changed, so both stages appear.

**Errors & Corrections.** A twin-brother twist was tried and abandoned, and the author wrote, "actually I meant the keeper's daughter narrates." Failed approaches are noted so they aren't retried, problems are listed with their resolutions, and the correction is kept verbatim as a learned preference.

**Active Work.** Scene three was half drafted. The entry names that task, quotes the line where drafting stopped and keeps the partial text.

**Pending Tasks.** The author asked for a title, which hasn't been started, so it is marked "explicitly requested." A final proofread was never mentioned outright and is marked "implied/assumed."

**Key References.** This heading gathers four kinds of detail: identifiers (IDs, paths, URLs, names, keys), values (numbers, dates, configurations, and credentials in redacted form), context (background, constraints, preferences) and citations of sources referenced along the way. For this chat, that means the character names, the story's 1923 date, the author's preference for present tense and an article on lighthouses that the author cited.